**The fhir-developer skill**

`fhir-developer` is one of the skills in Claude for Healthcare, Anthropic's plugin in the GitHub repository anthropics/healthcare. It supports FHIR API development in three areas: R4 resources, SMART authorization and endpoint patterns. Among its reference files is `references/bundles.md`, titled "FHIR Bundle Operations: Batch vs Transaction", which sets the two kinds of FHIR Bundle side by side. The plugin's README marks everything in it as experimental and not validated for clinical use.

```
/plugin marketplace add anthropics/healthcare
/plugin install healthcare@healthcare
```